# Architecture of the Sentry Triage Managed Agent

Claude Managed Agents are agents that Anthropic runs for the developer, with server-side sessions and sandboxed tools. The Sentry triage quickstart, kept at `managed-agents/sentry` in the anthropics/claude-quickstarts repository, applies them to a scheduled job. Its agent connects to Sentry's hosted MCP server, ranks the issues of the last 24 hours and, when Seer is available, asks Seer for root-cause analysis and remediation guidance. The result is a single page, `TRIAGE_REPORT.md`, written to `/mnt/session/outputs/`.

No host process has to stay running, because the two long-lived pieces both live on Anthropic's platform. The first is the schedule: the cron expression `0 9 * * 1-5`, meaning weekday mornings at 9 AM Eastern, fires a deployment, and the deployment starts a Managed Agents session. The second is a refreshable Sentry OAuth credential.

That credential is stored in an Anthropic vault as type `mcp_oauth`, keyed to `https://mcp.sentry.dev/mcp`. Anthropic attaches it to the agent's connection to that server and renews it with the stored refresh token. As a consequence, the sandbox never holds a token and the model never sees one.

This design explains why the guided setup sends the user to the browser twice. One authorization signs in Sentry's Agent Plugin for Claude Code, which serves the setup conversation. Claude Code owns that OAuth session and does not share it, while scheduled sessions need a credential of their own in the vault. The second authorization, which opens during `./agents/setup.sh`, supplies it.